Mariam maintains an MCP server for her logistics team. The server is private, and she wants Claude to be able to connect to it. She looks through the Claude marketplace for something built for that job.

The listing that matches is MCP Tunnels, a plugin found at claude.com/marketplace/plugins/mcp-tunnels. Its stated purpose is to "Connect Claude to a private MCP server through an Anthropic MCP tunnel." The tunnel is the link between the two ends: Claude on one side and Mariam's private server on the other.

To set the tunnel up, the MCP Tunnels plugin supplies a command, `/create-docker-mcp-tunnel`, which drives the Docker Compose quickstart end to end. The marketplace page also links to the plugin's source, so Mariam can read it before installing.